A Go service that passes its Claude API secret along when it switches to Claude Models on Google Cloud (Anthropic managed) gains nothing from it. The beta `googlecloud` client, like the platform's other SDK clients, authenticates with a Google access token and pays no attention to `ANTHROPIC_API_KEY` or `ANTHROPIC_AUTH_TOKEN`. It disregards `ANTHROPIC_BASE_URL` too. Asking an administrator for a fresh key fails as well, since the Claude Console can't issue API keys for this organization.

```go
client, err := googlecloud.NewClient(ctx, googlecloud.ClientConfig{})
```